**Mirrored networking for Claude Code on WSL2 with JetBrains IDEs**

Mirrored networking is a WSL2 networking mode that serves as an alternative fix when Claude Code on WSL2 doesn't detect a JetBrains IDE on the Windows host. To switch to it, add these lines to `.wslconfig` in your Windows user directory:

```ini
[wsl2]
networkingMode=mirrored
```

Then restart WSL by running `wsl --shutdown` from PowerShell. The mode requires Windows 11 22H2 or later. On Windows 10, create a Windows Firewall rule that allows WSL2 traffic instead.